Which pathology images Claude can work with in Concentriq LS depends on what the user can already access there. The Claude marketplace listing for the Concentriq LS plugin makes this claim, stating that the user's existing Concentriq permissions are respected. By that account, an image the user has no access to in Concentriq is not one that Claude works with through the plugin.